**Steering the next attempt after a wrong answer in Slack**

To influence what Claude tries next after it got something wrong in Slack, stay in the thread that holds the mistake. Two things belong in the reply: a statement that the answer is incorrect, and the answer that is right. Posting both in that thread corrects Claude Tag, the app that responds to `@Claude` mentions, and guides its following attempt at the same time.